The error log of an email-autocomplete plug-in fills with 400 responses right after a config change that added this field to every request:

```json
{
  "speed": "fast"
}
```

The plug-in calls Claude Opus 4.6 on Claude Models on Google Cloud (Anthropic managed). The field asks for fast mode, and Claude Opus 4.6 returns a 400 for it on this platform.

Moving to Claude Opus 5 is no cure: its fast mode exists only on the Claude API (Messages and Managed Agents), not here. The models that do have fast mode in Messages API requests on this platform are Claude Opus 5.5, Claude Fable 5.2 and Claude Mythos 5.2. For every other model the status is unconfirmed and needs a test. The developer can drop the field or switch to one of those three.